**What skills come with the IP plugin in Anthropic's claude-for-legal repo?**

The IP Counsel Plugin, named `ip-legal` in the claude-for-legal GitHub repository, has eleven skills. Setup is handled by cold-start-interview. For enforcement there are cease-desist, takedown and infringement-triage. The first-pass screens are clearance (for a proposed trademark), fto-triage (freedom to operate) and invention-intake (an invention disclosure). Two skills review material: ip-clause-review for agreements and oss-review for open source licenses. The remaining two are portfolio, which tracks registrations and renewals, and matter-workspace, which keeps clients and matters separate. Each skill has its own folder under `skills/` in the plugin.